Interim-status scaffolding is prompt text that forces a model to report progress at set points during a long agentic run. A typical line looks like this:

```text
After every 3 tool calls, summarize progress
```

Claude Sonnet 5 already keeps the user informed throughout long agentic traces, with updates that are regular and of higher quality. Developers who carry such a line in their Claude API prompts should try removing it when they run Claude Sonnet 5.